Apps that send no client assertion, known as public clients, have a two-parameter revocation request in signing in with Claude (beta). One parameter is `client_id`. The other can't be `user_profile_id` or `connection_id`: those earn a public client an `unauthorized_client` error, and a sign-in provides neither a user profile nor a `connection_id` in its token response. The second parameter is `token`, which is what revocation of a sign-in uses.